**Q: An old blog post talks about "putting words in Claude's mouth" via the Messages API. What's that technique for, and what comes back?**

The technique is a prefill: you write some text in an `assistant` message and make it the last entry in `messages`. It controls how the response begins, for example by opening in a fixed format or skipping a preamble. Claude picks up where your text stops, and the response contains only that continuation. To get the complete output, your application joins the prefill and the response's `text` value.

Check your model before you try it. The API accepts a prefill only on Claude 4.5 and earlier models, and only if the model isn't retired on the platform that you use. All other models return a 400 error.